**Q: Since `merchant_agent_sdk` runs on the Claude Code CLI, doesn't the merchant agent end up with all of the CLI's built-in tools too?**

It doesn't. The options built by `merchant_agent_sdk`, in Anthropic's commerce-agents repository, mount no built-in tool besides `Skill`, with one exception: `Task`, the delegation transport, is added when analysis is enabled. The merchant tools come from `merchant_tools.py`, which registers every contract in `merchant_agent.tools.registry` except `load_skill` and `run_analysis`, descriptions and schemas included, and executes each call through `MerchantToolExecutor`. Those registered names are allow-listed in the options under `permission_mode="dontAsk"`.